`AnthropicVertex`, the Python client for Claude Models on Google Cloud (Google managed), gives way to `AnthropicGoogleCloud` when you migrate to Claude Models on Google Cloud (Anthropic managed).

```python
# Google managed, global endpoint
from anthropic import AnthropicVertex

project_id = "MY_PROJECT_ID"
region = "global"

client = AnthropicVertex(project_id=project_id, region=region)
```

```python
# Anthropic managed
from anthropic import AnthropicGoogleCloud

client = AnthropicGoogleCloud()
```

The new client gets the project and workspace ID from environment variables, so you pass neither when creating it. Messages API calls need no changes apart from model IDs and any features that the new offering doesn't support.